**How to make up a skipped occurrence by hand in Claude Managed Agents**

Suppose that a scheduled deployment (an agent that runs on a cron schedule and creates a session at each firing) was paused over a holiday, and you want to replace the run that it skipped. Unpausing will not do that for you. UnpauseDeployment resumes from the next occurrence and performs no backfill of the triggers that the pause suppressed. A manual run fills the gap.

Managed Agents is in beta, so each request below needs these headers:

```
anthropic-version: 2026-10-21
anthropic-beta: managed-agents-2026-04-01
x-api-key: <key>
```

1. Leave the deployment paused for now. The pause that you set with `POST /v1/deployments/{deployment_id}/pause` holds back scheduled triggers only, and manual runs are still accepted.

2. Start the replacement run. It begins immediately.

   ```
   POST /v1/deployments/{deployment_id}/run
   ```

3. Find the record of the attempt. A manual trigger writes a `deployment_run` record just as a scheduled trigger does, and its `trigger_context.type` is `"manual"`.

   ```
   GET /v1/deployment_runs?deployment_id=...
   ```

   The results are paginated. To see only failed attempts, add the filter:

   ```
   GET /v1/deployment_runs?deployment_id=...&has_error=true
   ```

4. Restore the schedule once you are satisfied with the result.

   ```
   POST /v1/deployments/{deployment_id}/unpause
   ```

After step 4, the deployment fires at its next cron occurrence. If the pause covered several occurrences and you want a run for each, repeat step 2 for each one.